A developer who needs to know which Zoom webhook events exist for meetings, recordings, users and webinars can find all four groups in one file of the Zoom plugin for Claude. That plugin is partner-built and lives in the anthropics/knowledge-work-plugins repository on GitHub. The list belongs to its webhooks skill, at the full path `partner-built/zoom-plugin/skills/webhooks/references/events.md`.